**I shorten old tool outputs in the history to keep it small. Now requests fail. Related?**

*The Claude API says `The block is bound to a different conversation`.*

Yes, on a model with preserved thinking. There, a thinking block becomes invalid to send back once you change the system prompt, the tools, or any message that comes before the block. Shortening an older output edits a message ahead of later thinking blocks, and sending those blocks back causes the error.

To keep this conversation going, drop the invalid thinking blocks. To avoid the error in future, leave already-sent content as it was and append updates instead of editing it.